The `/ip-legal:invention-intake` skill, part of the ip-legal plugin in Anthropic's claude-for-legal repository, tells Claude never to do a prior-art search within the skill. A WebSearch for "does this already exist" is only a credibility check that the user could also run. If Claude does sanity-check novelty on the web, it must say explicitly that the result is context for the screen and not a prior-art search, and it must add this tag:

```
[web — verify]
```